**Code review pushback: a colleague says our plugin pipeline needs its own record of version IDs. Isn't the API already that record?**

Your colleague is right. In the Claude Enterprise Plugins API, a plugin's `served_version_id` tells you which version members receive right now, and that might be a version someone saved in claude.ai rather than one your pipeline chose. If you read the field and send it back, you could be setting a version that your pipeline never picked.

Save the ID each time the pipeline sets a version with `POST /v1/organizations/plugins/{plugin_id}`. The saved ID matters on runs that promote no build, for example when the new build's content scan blocks it. Those runs still send the request, and they send it with the version you want served, which is the ID from your own record.